The `betas` argument on `client.beta.files.list` is how Anthropic SDK code supplies the header needed to list the files of a Claude Managed Agents (beta) session. The filter `scope_id` takes the session's ID, and `betas` carries `managed-agents-2026-04-01`, which `client.beta.files` does not set on its own. In TypeScript-style syntax, with `session` as an existing session object:

```typescript
client.beta.files.list({
  scope_id: session.id,
  betas: ["managed-agents-2026-04-01"],
});
```